The Kolena connector for Claude, which turns a team's repeated document review into a Kolena Agent, provides 20 tools. Every tool name begins with the prefix `kolena_`, as in `kolena_create_agent` and `kolena_list_runs`. Taken together, the tools cover agents, folders, prompts, uploads, runs, accounts, workspaces, billing and usage.